Whether Claude can reach the web directly from a project chat in Claude Desktop on third-party (3P) comes down to the app version. Before 20.10192.0, web access within a project was limited to its threads, the tasks Claude launches from that chat. Starting with 20.10192.0, the project chat can reach the web too, governed by the settings that already apply to tasks. The tools that provide this access are Web Search and Web Fetch.